A tool result stuck on "sending" while chat messages clear normally points to a specific bug in a Claude Managed Agents client. The UI is probably treating the first echo of every event as the queued one and waiting for a second. No queued echo exists for `user.tool_result`, `user.custom_tool_result` or `user.define_outcome`, since the server processes them on receipt. The fix is to decide by value instead of by sighting order: a timestamp in `processed_at` means acknowledged, even the first time the event shows up on the stream.